Halfway through a tricky debugging thread in Slack, a backend developer named Sofia wants Claude to continue on a different model. She starts drafting a request to the admin team.

With Claude Tag, she can change the model from Slack herself. Asking Claude in a thread to switch models changes that thread. If her team later decides the whole channel should begin on that model, she can ask Claude to make it the channel default. That request changes the channel's **Model** setting, the one that decides which model new sessions start on.

The channel default has a limit: members can't change it from Slack when the scope's **Channel member edits** setting is **Block**. (A scope is a channel, a workspace, or the whole organization.) Sofia can check the outcome in the footer of Claude's reply, which names the model that handled it.